**Worked example: two purchases of Claude usage credits and a cancellation**

Dana subscribes to Claude Max and has enabled usage credits, the purchased balance that covers requests at standard API rates once her plan's included limits are fully used. She makes one purchase on November 20, 2026 and another on January 15, 2027.

*Which purchase expires?* The dividing date is December 7, 2026. Credits bought before that date don't expire, so the November purchase has no expiration. Credits bought on or after it generally expire 12 months after purchase, which puts the end of the January credits in January 2028. Any part of them still unused then is removed from her balance. The same rule would hold had the January credits come from a usage bundle or an auto-reload. Expiration dates differ in certain jurisdictions, so her actual date could vary, and the Consumer Credit Terms have more information.

*How does she confirm the date?* The Usage page in Settings lists her expiration dates. Anthropic also sends an email before purchased credits expire.

*What if she cancels Max in March 2027 with credits left?* Canceling brings no refund. Her balance stays on the account, but she can't use it unless she has an active paid plan.

*Can she ask for the money back anyway?* Usage credit purchases are non-refundable, except where local law requires a refund or in cases of fraud. Credits bought directly from Anthropic are also refunded on certain account moves or closures, such as upgrading to Team in place, but an ordinary cancellation is not one of them.